**Three headers behind a Skills call**

Three beta headers are needed when a request asks Claude to work with Skills, says the CLAUDE.md of the Skills cookbook in the anthropics/claude-cookbooks repository. One is named for code execution, one for the Files API and one for Skills itself, and each name ends in a date. The code execution header is `code-execution-2025-08-25`, the Files API header is `files-api-2025-04-14`, and the Skills header is `skills-2025-10-02`.